The chronology skill in the litigation-legal plugin (Anthropic's anthropics/claude-for-legal repository) explains its purpose by calling the chronology "the spine every narrative hangs on". The narratives it names are the statement of facts in a brief, reserve memos, settlement memos, deposition prep and witness prep. Its rationale for automating the job is that building a chronology by hand is slow and that AI is good at structured extraction. The skill attaches a caveat to that rationale: garbage in, garbage out.